**Where the person's ID goes**

Tomás is wiring a logistics company's HR system to its Anthropic organization so that departing staff lose their membership. His first draft puts the employee's identifier into a JSON payload, and he is unsure whether that is the right place for it.

The Remove User endpoint, one of the Claude API's beta organization endpoints, identifies the member in the URL. It takes a single path parameter, `user_id`, a string holding the ID of the User to remove. A path parameter is a value substituted directly into the address, here the last segment of `DELETE /v1/organizations/users/{user_id}`.

For a User whose ID is `user_01WxYzAbCdEfGhJkMnPqRsTu`, Tomás sends the `DELETE` request to:

```
https://api.anthropic.com/v1/organizations/users/user_01WxYzAbCdEfGhJkMnPqRsTu
```

His integration therefore needs each departing employee's User ID on hand before it builds the URL.